Zoho PageSense is listed on the Claude marketplace as an MCP connector under the name Zoho PageSense MCP Server. According to its listing, the connector lets AI assistants analyze and optimize website experiences and the behavior of website visitors. The listing says this work is done using natural language. The marketplace page for Zoho PageSense includes an "Add to Claude" link.